Deprecation of an Agent Skill is called for when failures persist across updates, when evaluations consistently fail, or when the workflow that the Skill supports is retired. Milder signals call for an update instead: the workflow has changed, or evaluation scores have declined. Any new version of these packaged instructions for Claude should be promoted only after the full evaluation suite passes.